Deleting credentials keeps a new install of a Claude Enterprise MCP tunnel from using the departing install's certificate authority (CA) again. An install is the tunnel stack on one cluster or host, and this work touches the departing one only. Use that install's own cluster context, name and directory. Backups follow a separate condition: delete any backup of these credentials when no install uses the CA.